# Worked example: a streaming fix in anthropic-sdk-python

Suppose a contributor to the Anthropic SDK for Python (GitHub repository anthropics/anthropic-sdk-python) has fixed a bug in how streamed responses are handled. These steps follow the repository's contributor guide, CLAUDE.md.

**1. Add the test case.** The contributor does not create a new test file. CLAUDE.md places streaming cases in the fixture-based tests under `tests/lib/streaming/`, which replays recorded responses kept in `fixtures/`, so the new case joins those tests.

**2. Reach for pytest's tools.** If the case has several variants, `pytest.mark.parametrize` covers them. An environment variable is set with `monkeypatch.setenv`, and a conditional skip uses `pytest.mark.skipif`. These are the three pytest tools that the guide lists.

**3. Type the commit.** The subject follows Conventional Commits with a scope, a format that opens with a type and puts the scope in parentheses. The guide's examples are:

```
feat(tools):
fix(client):
chore(internal):
```

Such subjects drive release-please, the tool that writes `CHANGELOG.md`. A subject with no type is dropped from the changelog sections.

**4. Pick the base branch.** The pull request targets the default branch, which is `main` in the public repository. It never targets `next`.

**5. Write the description.** It states what was wrong, with a before-and-after example, then what changed, then how the contributor knows it works. Should later commits change the scope of the pull request, the contributor updates the description so that it stays current.